**My Rust service sends Claude the same very long system prompt on every request. I've been passing it as a plain string to `params.system(...)`. How do I get it cached?**

Wrap the prompt in a `TextBlockParam` so that you can attach cache control, the marker that prompt caching uses as a breakpoint. Call `.cache_control(CacheControl::ephemeral())` on the block, then give `system()` an array containing it:

```rust
use anthropic::types::messages::{CacheControl, TextBlockParam};

let system = TextBlockParam::new(long_system_prompt).cache_control(CacheControl::ephemeral());
let message = client.messages().create(params.system([system])).await?;
```

In this code, `long_system_prompt` is your prompt text, `params` is a `MessageCreateParams`, and `client` is an `anthropic::Client`. Note the brackets in `[system]`. Afterwards, `message.usage.cache_read_input_tokens` shows how many tokens were read from the cache. The Claude API's Rust SDK is in beta.